**A cost to watch in high-effort coding sessions**

A large share of an agent session's cost can come from subagents, so it helps to know when a model launches them. One case appears after moving an agentic coding product off Claude Fable 5.1: at high settings of the effort parameter, for example `xhigh` or `max`, Anthropic saw the newer model use subagents to check work it had done itself. That behavior belongs to Claude Fable 5.2. Claude Fable 5.1, given identical tasks, started no such reviews.